An [AUDIT] line, in the claims ledger of the math-proof plugin's siege skill (`/math-proof:siege`), is the certification returned by a separate verify query, a worker task that checked the complete written proof chain and not a sketch or outline. The line must name the locator of that query, for example `round3_q2`. It must also cite the [GOAL] line, or a line that the [GOAL] line cites, by ledger id written as "entry 12" or "#12". Among the [AUDIT] lines, at least one has to cite the [GOAL] line itself.